**Header, token exchange, or nothing at all?**

*I've run production integrations for years and I'm migrating one to an EFS workspace. Is `anthropic-workspace-id` always the way to pick the workspace for a Messages API request?*

Not always; the mechanism follows the credential type on Claude Platform. The `anthropic-workspace-id` header is for a credential that works for more than one workspace. With a Workload Identity Federation token whose federation rule covers more than one workspace, you set `workspace_id` in the federation token exchange. With a Developer API key for one workspace, the key's scope already sets the workspace. Getting this right matters under Enterprise Frontier Safeguards (EFS), since a request through the wrong workspace can succeed without EFS.